**Some of our staff also belong to a partner company's Claude organization. Can I let that one organization into Claude Desktop and keep blocking the rest?**

Yes, add it to your allowed list in the Enterprise Admin Console:

1. Open **Organization settings > Desktop 3P > Connection** and find **Desktop sign-in**.
2. Click **Edit list** in the **Allowed organizations** row.
3. Add the partner organization's ID on its own line, below your own organization's ID.
4. Click **Save**.

Order matters if you haven't started blocking yet. When the **Block other accounts after a member signs in** switch is off, save the list before you turn the switch on. On a device that has the `forceLoginOrgUUID` key from device management, the key's value applies instead of the switch and the list.